**Troubleshooting Agent Skills: the Skill is not used, or a download fails**

Agent Skills are packages of instructions, metadata and optional resources that Claude uses automatically when relevant. When one does not behave as expected, work through these checks.

**Symptom: Claude does not use the Skill in a Messages API request.**
Confirm that the Skill appears in `container.skills` with both its `type` and its `skill_id`. Then confirm the request includes the code execution tool, because Skills run in that tool's container.

**Symptom: a Managed Agents agent lacks the Skill.**
Managed Agents uses a different mechanism from the Messages API. Check that the skill is attached in the agent's `skills` array, or that it is loaded from a GitHub repository mounted on the session.

**Symptom: the Skill is attached but does not trigger on relevant requests.**
Read the `description` in the Skill's YAML frontmatter. That text is what Claude compares a request with, and it must cover both what the Skill does and when to use it. A PDF Skill's description, for instance, can end with "Use when working with PDF files or when the user mentions PDFs, forms, or document extraction."

**Symptom: Skills are unavailable on Microsoft Foundry.**
Check the deployment type. Foundry supports Agent Skills on Hosted on Anthropic deployments only.

**Symptom: downloading a skill version does not work on Microsoft Foundry.**
The skill version download endpoint, `GET /v1/skills/{skill_id}/versions/{version}/content`, is not supported on Foundry, even for Hosted on Anthropic deployments.